Months of engineering time was the estimate that Box's own team put on building file generation itself. The work would have meant a distributed code-execution environment spread across the company's data centers, held to the 5-nines reliability standard, meaning 99.999%, that its customers expect. The demand was there: early users kept asking to generate presentations, documents and other formats. According to Anthropic's case study, Box decided the in-house path made no sense on timing, effort or focus, and the Box Agent got the capability through Anthropic's Skills API.